**Can people leave Claude Desktop open while I push the .pkg over the old Mac install?**

Plan the rollout for a time when the app is closed. In a third-party (3P) deployment, the `.pkg` should go over an earlier install while Claude Desktop isn't running on that Mac. If a new version does land on an open app, have people quit and reopen Claude Desktop soon afterward, or click **Relaunch to update** where it appears in the sidebar, which happens when `disableAutoUpdates` is set. Until they do, new windows and some features may fail on macOS, even though the window that's already open keeps working.